# Message templates for end customers in the ZDR application process

These drafts are for a vendor that builds on the Claude API and whose end customers apply to Anthropic for zero data retention (ZDR) on Covered Models. The vendor keeps one workspace with ZDR and another with 30-day retention, and reads approval from the `data_retention_exemption` status on each end customer's user profile.

## Status isn't `active`

The response doesn't say why, so the first two questions go to the end customer, in this order.

> We don't see an active ZDR approval on your user profile. First, is your application to Anthropic in review, declined, or still approved? Second, did you link the user profile to the same organization that Anthropic approved? Your requests remain on 30-day retention for now.

## Status is `active`, move pending

Approval alone doesn't start ZDR, and the end customer should hear that from you.

> Anthropic's approval now shows on our side. ZDR applies only after we send your requests through our workspace with ZDR, and we'll confirm when that's done. It covers your internal use. If you serve Claude to your own customers, those requests stay in the workspace with 30-day retention.

## Ending ZDR

Send this before touching the routing. The end customer is told first, and the requests move afterward.

> We're going to stop offering ZDR on your account. After this notice, we'll move your requests to our workspace with 30-day retention.

Add names and dates as needed, but don't promise a review date, since Anthropic's review of an application can take several weeks.